**Can a request field I've sent for ages just stop being accepted?**

*Pretty new to maintaining our Claude API integration. I figured that when we upgrade, the request body stays valid and only the model name changes. Is that safe to assume?*

It isn't. Anthropic deprecates more than models: occasionally it also deprecates request parameters that no longer apply to current models. That can reach you in two ways. A new model can reject a deprecated parameter, so changing the model name may break a request. A new API version can go further and remove the parameter for every model. `temperature`, `top_p` and `top_k` show both routes: earlier API versions reject non-default values on Claude 4.7 and later models and Claude Mythos Preview, and API version `2026-10-21` removes them.